`installedUpdateEnforcementHours`, when set in a managed profile for Claude Desktop 18.19841.0 or later, also makes the app take `installedUpdateEnforcementEnabled` from the profile alone, meaning that it ignores other sources' values for that key. `relaunchEnforcementHours` and `configRecheckIntervalMinutes` each have that effect on the other. The two proxy keys, `egressProxyUrl` and `egressProxyPacUrl`, each have it on the other and on `relaunchEnforcementHours`.